On Monday morning, Henrik starts Claude Code and checks `/mcp`, the list of MCP (Model Context Protocol) servers. Most servers from his plugins are connected, but a ticketing server reads `cached`. A local build helper that failed to connect five minutes ago hasn't been tried again, even though he restarted the session. He suspects a broken install.

Both results are normal startup behavior. When a session starts, Claude Code automatically connects the MCP servers of enabled plugins, with two exceptions. A remote plugin server, meaning one that uses the HTTP or SSE transport, can show the `cached` status in `/mcp` instead if it has been used before. For a stdio plugin server, such as Henrik's build helper, Claude Code skips the connection when that server's connection failed less than 15 minutes earlier.